Two interruptions hit a theatre's rehearsal-scheduling agent in one week. After the first, a polite shutdown, its notes survived. After the second, a forced termination, the cast changes were missing and the next job would not start.

Those are the two ways a self-hosted Claude Managed Agents worker (`EnvironmentWorker`, in the Python, TypeScript or Go SDK) can stop mid-session with memory stores attached. A cancelled worker skips the final sync, yet it still uploads changed memory files and removes the store directories. A killed worker runs no teardown at all.

After a kill, the store's directory stays under `/mnt/memory/`, and the worker refuses any work item whose store path is already occupied. Remove the leftover directory before the next session that attaches that store; unsynced edits in it are lost. Self-hosted memory stores are unavailable on Claude Platform on AWS and Claude Models on Google Cloud (Anthropic managed).